As needs grow, a developer who began by giving Claude Code single one-off tasks can move to parallel agent teams, turning one agent into a fleet. That path from solo work to many agents running in parallel is taught by Anthropic's Claude Code specialist team in the webinar "Claude Code: Foundations".